**Quick check: under the Engineering plugin's incident-response skill, each update is supposed to say when the next one is coming, correct?**

Correct. The communication guidance in the incident-response skill of Anthropic's Engineering plugin says: "Provide clear, factual updates at regular cadence." It then lists four things to include in an update: what's happening, who's affected, what the team is doing, and when the next update is. The timing of the next update is therefore one of the listed elements. The guidance asks for a regular cadence without naming a specific interval, and setting up that cadence is one of the tasks in the skill's Communicate phase.